**Q: It's only a throwaway Java prototype on my laptop. Surely `.apiKey(...)` with a literal string is the quick way to reach Claude?**

The environment route is shorter, and it's the preferred one for local development with the Anthropic Java SDK. Don't hardcode the key. Set `ANTHROPIC_API_KEY` or `ANTHROPIC_AUTH_TOKEN`, or create a profile with `ant auth login`, and then one line gives you a client:

```java
AnthropicClient client = AnthropicOkHttpClient.fromEnv();
```

The explicit form does exist:

```java
AnthropicClient client = AnthropicOkHttpClient.builder()
    .apiKey("your-api-key")
    .build();
```

Its purpose is narrower, though. Keep it for the case where your program must inject one specific key into the client. A laptop prototype doesn't normally have that requirement, so `fromEnv()` fits it.